A typo in a config file gives a library's reading-recommendation bot a model name that doesn't exist. Its error handler treats any 404 as "the server forgot the chat" and resends the whole history, so the logs fill with pointless recoveries while the real mistake stays hidden.

The bot uses message threads, a beta Messages API feature (header `message-threads-2026-08-12`) that keeps a conversation on the server briefly. When the API can't continue a thread, the continue request returns a 404 with `error.details.error_code: "thread_not_found"`, and it gives no reason. A 404 for an unknown model is not a thread error, and resending the conversation isn't the remedy.

The handler should read `error_code` first. Only on `thread_not_found` does it replay, meaning send the full conversation in a new create request. Other 404s should be reported as they are.